Every night, a test engineer's integration suite sends sample spreadsheets to Anthropic's API, and nothing removes them afterward. She wants a teardown step in her Go tests that gets rid of each one by its ID.

The method for that is `client.Beta.Files.Delete`, part of the beta Files API in the Anthropic Go SDK. It takes three arguments: the context, the file ID as a string, and an `anthropic.BetaFileDeleteParams` value. It sends DELETE /v1/files/{file_id}.

```go
// body is an anthropic.BetaFileDeleteParams
for _, fileID := range uploadedIDs {
	deleted, err := client.Beta.Files.Delete(ctx, fileID, body)
	if err != nil {
		return err
	}
	log.Printf("%+v", deleted)
}
```

The variable `deleted` has type `*anthropic.BetaDeletedFile`. That is a different type from the `*anthropic.BetaFileMetadata` that `Upload` and `GetMetadata` return. Since each call names one file ID, her teardown loops over the IDs that the suite recorded.